The prompt cache on the Claude API has a default lifetime of 5 minutes. Every time the cached content is used, the cache is refreshed, and the refresh adds no cost. When 5 minutes is too short for a workload, prompt caching also offers a 1-hour cache duration, which comes at additional cost.